`group_by[]` breaks out the results of the Claude API's `GET /v1/organizations/analytics/connectors` (Get Connector Usage; Claude Enterprise plan, `read:analytics` scope). It supports `product` for product surfaces, `rbac_group_id` for RBAC (role-based access control) groups and `user_id` for members, with at most 100 entries; an unsupported dimension returns 400. Grouped rows carry the requested dimension values as additional fields, and they paginate through `next_page` just as ungrouped responses do.

```
GET /v1/organizations/analytics/connectors?date=2026-06-10&group_by[]=user_id
```